`closed_at` and `closed_by` are the two close fields in the quality register record, a handoff contract of the claude-for-manufacturing plugin in the GitHub repository anthropics/claude-plugins-official. `closed_at` is a timestamp with zone, or null, and records when the user said to close the NCR (nonconformance report). `closed_by` is a string, or null, and records who said so, as they gave it. The `ncr-writeup` skill writes both. They are required only when the row's `status` is `closed`, so an open row can carry them as null:

```yaml
closed_at: null
closed_by: null
```